# Code review: a script that swaps an MCP tunnel's self-supplied CA

The change targets a Claude Enterprise MCP tunnel on Helm whose certificate authority (CA) and key were supplied through the Secret `tunnel-ca`. The submitted script:

```bash
cd ~/company-ca
kubectl -n mcp-tunnel create secret generic tunnel-ca \
  --from-file=ca.crt --from-file=ca.key
helm upgrade mcp-tunnel \
  oci://us-docker.pkg.dev/anthropic-public-registry/charts/tunnel:<chart-version>@<chart-digest> \
  -n mcp-tunnel \
  -f values.yaml
```

**Comment 1: don't deploy the company CA.** Whoever can read this namespace's Secrets can read the CA key, and the same is true of `data/` on Docker Compose. Generate a CA for this tunnel only, in a new and empty directory, and add it to the tunnel with an Owner:

```bash
(umask 077; openssl req -x509 -newkey ec -pkeyopt ec_paramgen_curve:secp384r1 \
  -pkeyopt ec_param_enc:named_curve -nodes -sha384 -days 1825 -keyout ca.key -out ca.crt \
  -config <(printf '%s\n' '[req]' prompt=no distinguished_name=dn x509_extensions=ca \
    '[dn]' 'CN=MCP Tunnel CA' '[ca]' basicConstraints=critical,CA:TRUE,pathlen:0 \
    keyUsage=critical,keyCertSign,cRLSign subjectKeyIdentifier=hash))
```

**Comment 2: use a new Secret name.** The script reuses `tunnel-ca`. Create the Secret under a different name in each cluster, running the command from the new CA's directory. Write down the current value of `certificates.caSecret`, then change that value to the new name.

**Comment 3: force setup.** The upgrade that issues the server certificate needs `setup.force=true`, at the chart version and digest from your records:

```bash
helm upgrade mcp-tunnel \
  oci://us-docker.pkg.dev/anthropic-public-registry/charts/tunnel:<chart-version>@<chart-digest> \
  -n mcp-tunnel \
  -f values.yaml \
  --set setup.force=true
```

**Comment 4: handle Argo CD separately.** For an install that Argo CD manages, skip the `helm upgrade`. Set `setup.skip: false`, run one full sync, and set it back to `true`.